Preserving documents under a legal hold remains the work of IT and of the custodians named in the notice, even when the claude-for-legal litigation-legal plugin is in use. A departing custodian produces a flag whose purpose is to let IT preserve at system level; the plugin's skill does not reach into company systems. Issuing the notice without enforcing it is a stated limit of the `legal-hold` skill.